A math circle leader has told her students that splitting into cases can be a detour, and one of them asks for a worked shape of that idea.

The math-olympiad skill in `anthropics/claude-plugins-official` gives one. The goal is to prove f(n) ≤ cn for a constrained function f, with a case split on a prime p dividing f(n). One branch closes by index arguments in (ℤ/p^e)\*. The other has the same group structure, but its arithmetic gives no contradiction. The fix is to plug the hypothesis "p | f(n)" back into the governing equation, which implies f(p) = p itself. From there, a Fermat+Dirichlet argument kills both branches in three lines. The skill calls the split a detour, because it split on a variable that takes a known value under the hypothesis.